**Two Windows PCs, both with Git Bash. Claude Code has the PowerShell tool on my claude.ai login but not in my Bedrock session. Why?**

On Windows with Git Bash, the default varies with how you connect. For claude.ai and Console accounts, the PowerShell tool is enabled out of the box, and `CLAUDE_CODE_USE_POWERSHELL_TOOL` set to `0` disables it. Sessions on Amazon Bedrock, Google Cloud's Agent Platform, or Microsoft Foundry don't get that default, so there you enable the tool yourself with `1`. On the Bedrock machine, in PowerShell:

```powershell
$env:CLAUDE_CODE_USE_POWERSHELL_TOOL = "1"
claude
```

This distinction applies only where Git Bash is present; on Windows without it, Claude Code enables the tool automatically.